Carvana's wholesale platform team had declined to adopt the Slack bots that the online car retailer built in-house, but it went all in on Claude Tag, Anthropic's AI agent for Slack. Alex Devkar, Carvana's SVP of Engineering and Analytics, explained the change in Anthropic's case study: "Once the team saw that Claude Tag had the capabilities and controls it needed, they were able to adopt with confidence."